**Letting the server compare your requests**

Logging and diffing request bodies by hand is one way to find what broke a Claude API prompt cache. On platforms that support it, the API can run that comparison itself, though only after you opt in. Chain the requests together: set `previous_message_id` to `null` on the opening call, then pass the prior response's `id` on each call that follows, never skipping a request.

```json
"diagnostics": {"previous_message_id": null}
```

That field lives inside a `diagnostics` object, and the feature it turns on is cache diagnostics.